**Troubleshooting Admin API keys and `org:admin` tokens in the Claude Console**

A Claude Console organization is managed with either a Console Admin API key or a token with the `org:admin` scope. These entries match common symptoms to their causes.

**You can't create an Admin API key.** Check the account type and your role. Individual Console accounts can't create one; using the Admin API requires setting up an organization. Inside the organization, creating the key takes the admin role.

**Your program can't read the Compliance API's Activity Feed.** There are two likely causes. The program may be using an `org:admin` token, and the feed is readable only with a Console Admin API key. Or the key may be older than the moment the Compliance API was enabled. Such a key can't read the feed, so create a new one after enabling the API and swap it in.

**The key can't invite a member.** Inviting members counts as a sensitive action, and by default only a token performs sensitive actions. Use a token with the `org:admin` scope.

**The key can't manage service accounts or federation.** Those tasks belong exclusively to the `org:admin` token.

**A Messages request doesn't work with the admin key.** An Admin API key is for APIs that manage and report on the organization, such as the Admin API and the Compliance API, and it can't call Claude. Messages, Files and Managed Agents work with the other kind of key, a Developer API key.